**Q:** Callback handler catches `user_profile_already_linked`. Enough, or can it show up elsewhere?

**A:** Handle it at the token endpoint too. In Claude Platform OAuth linked billing (beta), the error arrives in one of two places. If the person returns to your app, the redirect carries `error=user_profile_already_linked` with your `state` value. If the conflicting connection (the record tying a Claude organization to one of your user profiles) was made after the approval, the code exchange returns the error.

For the redirect case where the organization already has a connection, `auth.claude.com` has already asked the person to contact you with this error code, so expect them to quote it.